After Lucía added a long, heavily cross-referenced style guide to her team's review rules, the automated reviewer seemed to forget everything, even the older rules that had worked for months.

The guide pushed the repository past a link limit in Claude Code's Code Review. The root `REVIEW.md`, which holds review instructions, and the files it includes through `@` lines can hold at most 64 Markdown links in total. Past that limit, the review skips the whole root `REVIEW.md`, not only the included files, and the check run on the pull request says that the instructions weren't applied.

Some links don't count: those to `http`, `https`, or `mailto` addresses, those to `#` anchors, and links in an included skill file (`SKILL.md`). Lucía counts only the remaining links, such as those to other repository files, and removes enough to reach 64 or fewer.